Retrieving a federation issuer (a registered external OIDC identity provider) through the Claude API's beta Get Federation Issuer endpoint starts with getting an OAuth access token scoped to `org:admin`, because the endpoint refuses Admin API keys. Such a token has two possible origins. It can come from a workload identity federation rule, abbreviated WIF, or from logging in with the command `ant auth login --scope org:admin`.